Priya, a department head at a logistics company, has been asked to connect Claude to the company's central login. She uses Claude daily on the company's Enterprise plan but doesn't know if her account lets her do the job.

What she has been asked to configure is single sign-on (SSO), and the role needed for it depends on the product. On a Claude Team or Enterprise plan, the person setting it up must be an Owner or Primary Owner. In a Claude Console organization, that person must be an Admin.

Priya checks her role first. If she is neither Owner nor Primary Owner, someone who holds one of those roles has to do the setup. Her colleague in engineering, who wants SSO for the company's Console organization, needs the Admin role there instead.